The `reply_mode` setting in the Claude Tag API (beta, Claude Enterprise organizations only) is an object with a `type`, for example:

```json
{"type": "mention_only"}
```

It governs how Claude participates in a Slack channel. The four types and their claude.ai names are `automatic` (**Respond automatically**), `mention_only` (**Only when @-mentioned**), `always_awake` (**Always awake**) and `thread` (**Start a thread session for every top-level message**).